**Planning for a compromised membership admin**

A solar-panel installer's developer inherits a lockout script from an engineer who moved on last spring. She has two doubts: whether it can act on the people who administer accounts, and whether the departed engineer's credential still functions.

The script calls `POST /v1/organizations/users/{user_id}/sign_out`, a beta endpoint of the Claude Enterprise Admin API that signs a member out of Claude everywhere. A key with the `write:members` scope reaches members with the `membership_admin` role, owners, and members whose custom roles carry the permission to manage owners. The organization's own primary owner is the exception. The key also stays valid after its creator leaves the organization or changes role.

For a fallback without code, owners and the primary owner can sign out those same people with **Sign out everywhere** on the Members page of claude.ai organization settings.